**Reading `input_transformations` on the Claude Messages API**

On Claude models with preserved thinking, such as Claude Fable 5.1 and Claude Fable 5.2, the `signature` of each `thinking` block records the conversation that produced it. When a later request replays the block, the API checks the record against what was sent. The contractual report of that check is `input_transformations`, a top-level field of the response body that sits beside `usage`.

The field depends on a beta header. Send `anthropic-beta: thinking-binding-controls-2026-08-01` and every response from a thinking-capable model includes it. Leave the header off and the field is absent, so any drop happens silently.

An empty array, `[]`, means that no block was removed and none failed the check. Otherwise the array has one entry for each affected block, and two types exist: `thinking_dropped` and `thinking_mismatch_allowed`. A dropped block looks like this:

```json
{"type": "thinking_dropped", "path": "messages.7.content.0", "reason": "prefix_binding_mismatch"}
```

This entry says the block was removed. The `path` indexes the `messages` array exactly as the client sent it, so `messages.7.content.0` can be looked up directly in the request body.

The `reason` takes one of three values:

| `reason` | Meaning |
|---|---|
| `prefix_binding_mismatch` | Your conversation history changed. |
| `model_binding_mismatch` | The conversation moved to a model that cannot read the block. This is not a bug in your code. |
| `organization_binding_mismatch` | Another account sent a Claude Fable 5.2, Claude Mythos 5.2, Opus 5.6, Sonnet 5.5+ or Claude Haiku 5.5 block. |

Later checks add new values, so a parser should skip any entry whose `type` or `reason` it does not recognize.